An accounting software company has just added two Claude workspaces, one for business clients who qualify for zero data retention (ZDR) and one for those who don't. Its old workspace has tuned limits and runs US-only inference. The developer expects the new ones to behave identically and is ready to switch production over tonight.

A freshly created workspace inherits nothing from other workspaces' settings. Before any traffic moves, the developer should review each one:

- Look at the spend limits and rate limits.
- Check the data residency settings, since this company uses US-only inference.

One more check depends on how the company agreed to its terms. If it signed ZDR terms outside the Verification Portal, it should ask its Anthropic account team before sending traffic through a new workspace. These checks apply on the Claude API, Claude Platform on AWS, and Claude Models on Google Cloud (Anthropic managed).